**A preview sounds read-only to me, so previewing a quote in Zoom Commerce should need just the read scope, right?**

That belief is mistaken. In the granular OAuth scopes reference of the Zoom plugin for Claude (anthropics/knowledge-work-plugins), previewing delta quote metrics and subscriptions in a quote uses `zoom_commerce:write:quote:admin`. The same write scope is listed for creating a subscription quote for a Zoom partner, updating one, and submitting a subscription quote for provisioning. Only two endpoints in the Zoom Commerce Quote group use the read scope, `zoom_commerce:read:quote:admin`: getting all quotes for a Zoom partner and getting quote details by quote reference ID.